**Choosing an SDK version for newer Claude models**

Rafael looks after a customer-support bot written in C# whose dependencies were frozen in late June 2026. His manager wants to compare several newer Claude models, and Rafael needs to know how far to move the Anthropic C# SDK.

Support for these models arrived in three releases:

- Version 12.33.0 (2026-06-30) added `claude-sonnet-5`.
- Version 12.39.0 (2026-07-24) added `claude-opus-5`.
- Version 12.45.0 (2026-09-01) added `claude-fable-5-1` and `claude-mythos-5-1`.

For SDK support of all four, Rafael needs 12.45.0 or later, while 12.39.0 is enough for `claude-sonnet-5` and `claude-opus-5`. Going to 12.45.0 passes through 12.44.0 (2026-08-27), which renamed types and properties in `client.Beta.Files` and `client.Beta.Skills`, so any code using those beta services needs review during the upgrade.